A car rental company's tool loops over several Claude configurations for its branch Slack channels and reuses one list of child IDs for all of them. Many calls return `404`, even though each ID came from a real response.

In the Claude Tag API, a beta for Claude Enterprise organizations only, these resources are looked up under the Claude Tag Bundle named in the path. A valid credential ID (`apc_`) or domain entry ID (`apr_`) returns `404` when that Bundle doesn't hold it.

A Bundle target (`btgt_`) names the channel or workspace that a Bundle is attached to. Its valid ID returns `404` in three cases: the target belongs to another Bundle, it was detached, or its channel or workspace isn't set up in Claude Tag anymore.

The tool should store each child ID alongside its own `capp_` Bundle ID and send the two together.